**Q: Why can't my single-page app call the token endpoint for signing in with Claude straight from front-end JavaScript? I picked Public client like the Console suggested.**

The token endpoint doesn't support CORS, so code running in a browser page can't use it directly. The Claude Console does list browsers under **Public client**, but that choice won't work for an app that runs only in a browser.

Add a back end, a server that you run, and choose a confidential client instead. The back end then authenticates your app with either a signed JWT client assertion (`private_key_jwt`) or a client secret. Signing in with Claude is in beta, so endpoints and behavior can change.